Back from a three-week break, Ana finds that some of her Claude conversations have vanished from the main list in VS Code while others of the same age remain. She never moved anything.

The Claude Code VS Code extension archives sessions (saved conversations) automatically after 14 days without activity. It skips any session that is open, unread, or in a group, which explains the ones that stayed. The missing conversations now sit under **Archived sessions** at the bottom of the list, visible when no filter is on.

If two weeks is too short for her pace, Ana can use the `archiveInactiveSessions` setting to change the number of days or to turn automatic archiving off.

Archiving doesn't preserve a session forever. Claude Code's automatic cleanup, which deletes sessions after 30 days by default, still deletes archived ones.